> Hi, still learning this. How will Claude Managed Agents tell me that one of the agents in a workflow run needs my app to execute a custom tool? Is there a status I poll?

Watch for the `agent.custom_tool_use` event and respond as soon as it shows up. Session status is a poor trigger. During a workflow run (beta), each agent works in its own session thread, and the session turns `idle` with `requires_action` only when no thread is working and some thread is waiting on your client.

Picture a run reading contracts: one thread calls your lookup tool while others are still busy. The session stays `running`, yet that thread is blocked on you. A client that held its reply until `requires_action` would leave the thread stuck for as long as any other thread kept working.